On a Friday afternoon, a support lead has a customer's bug report in hand, a long comment thread she hasn't read, and a request to tell customers what shipped. Her company tracks engineering work in Shortcut, and she wonders what she could hand to Claude.

The marketplace listing for the Shortcut plugin for Claude suggests five kinds of request. She can ask what's left in the current sprint, find the open bugs assigned to her, file a story from a bug report and add it to this sprint, summarize the discussion on a story, or draft release notes from everything the team finished this week. Three of them match her afternoon: she gives Claude the bug report to file, asks for a summary of the thread, and asks for the week's release notes.